Suppose an agent must read a sales export and return a written summary as a file. Claude Managed Agents (beta) covers both halves of that exchange with the Files API. The export travels in by being uploaded and named in the session's `resources`. The summary travels out once the agent writes it under `/mnt/session/outputs/`, a directory that exists in Anthropic-hosted sandboxes but not self-hosted ones, where it is captured for later listing and download. Together these two paths form the session's bidirectional file bridge.